# Incident review (illustrative): a payment sent while an async check was still running

**System.** A purchasing agent on the Claude API used a model that supports async tools and two custom tools: `match_invoice`, which took several minutes, and `send_payment`. The team had adopted async tools so that the agent wouldn't go silent during matching. The application answered `match_invoice` at once with a running result, a `tool_result` block with `"status": "running"`, and sent the output afterward as a late result.

**What happened.** Claude called `send_payment` before the match finished, and the application ran the payment.

**Finding 1: no gate in code.** The team assumed that declaring the wait tool, which gives Claude a way to wait for a result, would keep payments in order. While a call runs, Claude can call a risky tool, such as a payment or a deploy, before an approval or a check has passed. The application's own code has to enforce that check.

**Finding 2: the first result sounded final.** It listed the line items matched so far and included text copied from the supplier's invoice. Content that reads like an outcome can lead Claude to treat the call as finished, and text from sources outside the team's control should be left out of a first running result.

**Fixes.** The handler for `send_payment` now runs the payment only after the application has recorded a passed match. The first result was shortened, and match output moved to late results:

```json
{
  "type": "tool_result",
  "tool_use_id": "toolu_01",
  "content": "Started job 31. The invoice match is still running.",
  "status": "running"
}
```